**Q: What happens in a growth-pulse report when one of my tools is disconnected or its login has lapsed?**

The output template for the growth-pulse skill, in Anthropic's Small Business plugin, tells Claude to name the unavailable sources once, at the bottom of the report, and to say what would fix each one. Its example covers two cases:

```
Sources unavailable this run: HubSpot (auth expired — reconnect and funnel
conversion returns), Google Ads (not connected here — export the campaign CSV).
```

For HubSpot, whose authorization expired, the fix is reconnecting, which brings funnel conversion back. For Google Ads, which is not connected in that example, the fix is exporting the campaign CSV.